The `type` field of a Claude API citation object shows what kind of document was cited and which position fields to read. `char_location` signals plain text and brings a 0-indexed `start_char_index` with an exclusive `end_char_index`. `page_location` signals a PDF and brings a 1-indexed `start_page_number` with an exclusive `end_page_number`. Exclusive means that the end position itself lies outside the cited range.

```json
{
  "type": "char_location",
  "cited_text": "The exact text being cited",
  "document_index": 0,
  "document_title": "Document Title",
  "start_char_index": 0,
  "end_char_index": 50
}
```